**Q: My agent has to read outside content and then take action, so I can't just drop one half. How should I architect this on Claude Managed Agents?**

Claude Managed Agents (beta) has three recommended designs for an agent that reads untrusted input (text outsiders can write) and also acts:

1. **Separate reading from acting.** Within one multiagent session, a lead agent hands tasks to a fetcher that reads the web and to a writer that changes files or records.
2. **Offer one narrow custom tool.** Your application runs it, checks its input and keeps the credential. A support agent that reaches an order API only through `lookup_order` follows this pattern.
3. **Put a person in the loop.** Set the `always_ask` permission policy on the powerful tool so that someone approves each call.